On 2026-08-23, the Model Context Protocol (MCP) group that evolves transport bindings and transport-adjacent protocol architecture got the first entry in its charter's changelog. No earlier date appears in that changelog. The entry marked the initial charter of the MCP Transports Working Group, the group whose repository is `modelcontextprotocol/transports-wg` on GitHub.